Owen, a backend developer at a furniture retailer, has finished provisioning and now has a JSON response on his screen. He can't find a setting that links his order-lookup MCP (Model Context Protocol) server to the route he just created, and he wonders how traffic is supposed to find it.

The link is the hostname. In the Claude API's Tunnels API, `POST /v1/tunnels` returns a `BetaTunnel` object whose `domain` field is the Anthropic-assigned hostname for the tunnel. MCP server URLs whose host is a subdomain of that value are routed through the tunnel. Owen therefore writes his server URL with a host formed from a label, a dot and the returned `domain` value.

The tunnel rejects MCP traffic until at least one CA (certificate authority) certificate is added. The Tunnels API is in research preview, requires `anthropic-beta: mcp-tunnels-2026-06-22`, and may change without a deprecation period.